**Prefix matching in Claude prompt caching**

Prefix match is the rule that governs prompt caching, the Claude API feature that caches large context to reduce costs. The prefix is the leading portion of the prompt. A change to any byte, at any position in that prefix, invalidates everything that follows the change. Even a one-character edit near the start of a long system prompt therefore invalidates the remainder.